**Helping users connect a server name to its URL**

The MCP Registry never verifies control of a remote URL, yet users can still see that a Model Context Protocol server's name and URL share a publisher when the name reflects the URL's domain. A publisher hosting on a domain they control gets that match by publishing under the domain's namespace. The methods to consider for this in the preview Registry are DNS authentication and HTTP authentication.